`UpdateMemoryStore` is the IAM action for changing what a Claude Managed Agents memory store holds on Claude Platform on AWS. It authorizes creating a memory (`POST /v1/memory_stores/{id}/memories`), updating or deleting one (`POST` or `DELETE /v1/memory_stores/{id}/memories/{id}`), and redacting a memory version (`POST /v1/memory_stores/{id}/memory_versions/{id}/redact`). Its read counterpart, `GetMemoryStore`, authorizes four `GET` routes inside a store: `/memories`, `/memories/{id}`, `/memory_versions` and `/memory_versions/{id}`. Memories and memory versions have no dedicated actions beyond these two.